Teams that reach Claude through AWS billing and IAM authentication can subscribe to Claude Managed Agents webhooks, use multiagent orchestration, and run self-hosted sandboxes, which move tool execution out of Anthropic's infrastructure. All three have been available on Claude Platform on AWS since May 29, 2026. On the permissions side, that update introduced additional IAM actions along with the `AnthropicSelfHostedEnvironmentAccess` managed policy.